Jun, a junior engineer at a furniture retailer, wants his first Claude API project to impress. His assignment is to generate product descriptions from spec sheets, and he proposes handing Claude a box of tools and letting it work out everything itself. His mentor asks what the merchandisers will care about.

Jun's proposal is an agent, a design in which Claude plans its own use of basic tools. The general recommendation runs the other way: implement workflows, which are predefined series of calls to Claude, wherever possible, and resort to agents only when they are truly required. An engineer's primary goal is solving problems reliably, and users want a product that works consistently. They probably don't care that a fancy agent sits behind it.

Spec sheets to descriptions is a known sequence, so no agent is required. Jun builds fixed calls that extract features, draft copy and check style.